None of the Anthropic access records at a household moving company has ever included a profile ID. Its developer concludes that the newer record format cannot apply and closes the ticket to support it.

That conclusion is wrong for the Access Transparency transparency log on Claude Platform (beta, available through the Compliance API). Each event is stored as a leaf whose first byte is a schema version, and the log's current state picks that version, not the event's contents. After an organization's log starts writing a version, every new leaf uses it until the log starts the next one. This holds even when an event has none of the version's optional fields.

So once the log begins writing `0x02`, an event lacking `user_profile_id` is stored as a `0x02` leaf. Its JSON equals the `0x01` form, but the first byte differs, and so does the hash. The company's verifier should rebuild such events under both versions.